# Architecture review: workspaces and content location on Claude Platform on AWS

*Questions raised about a proposal to run a document summarizer on Claude Platform on AWS, the Claude API platform that Anthropic operates and AWS Marketplace bills.*

**We already have Claude API workspaces with Anthropic. Why does the plan create new ones?**
Signing up provisions a new Anthropic organization tied to our AWS account, and an existing organization can't be turned into one. Workspaces, API keys and Claude Console settings from the first-party organization don't come along, so the summarizer needs a workspace created in the new organization.

**Our Claude Enterprise plan was procured through AWS Marketplace. Does that organization count?**
No. The Claude Platform on AWS organization is separate from it as well.

**When can the workspace be created, and how do we refer to it?**
The AWS Console prompts for one after Anthropic organization setup is complete. At that point the service page shows a sidebar with **Home**, **API keys**, **Quickstart** and **Workspaces**. The ID, `wrkspc_` followed by an alphanumeric identifier, appears under **Workspaces** and in the Claude Console.

**What credentials will the summarizer use?**
Either AWS credentials or an API key generated in the AWS Console. The Claude Console is not where these keys are made.

**Where do the prompts and summaries go?**
Anthropic processes and stores them on AWS infrastructure. The workspace's creation time matters: for a workspace created before September 18, 2026, 00:00 UTC, Anthropic might process and store content outside AWS. Anthropic's data use policies describe how both content and metadata are processed and stored.